Before moving agent tools onto your own hosts, check that your team can harden those hosts, limit their network access, mount files and GitHub repositories, and manage the sandbox lifecycle. It must also manage the environment key with which the worker, your tool-executing program, authenticates; Claude Platform on AWS and Claude Models on Google Cloud (Anthropic managed) use the platform's credentials instead. What the agent can reach is then decided by your network policy. Claude Managed Agents (beta) assigns all of this to you under the self-hosted sandbox option.